**Comparing clients: who fetches the pages of a cost report?**

Cost reports from the Usage and Cost Analytics API arrive in pages. That holds for the beta reports that split Claude Enterprise usage and cost by claude.ai project, by project tag (a key-and-value label on a project), or by both; their beta header is `analytics-usage-cost-2026-08-24`. How much paging work falls to you depends on the client.

| Client | Paging |
| --- | --- |
| SDK | Requests every page for you |
| `ant` CLI | Requests every page for you |
| cURL | You request each page |

**Python SDK.** A plain loop visits all the rows for November 2026:

```python
import anthropic

client = anthropic.Anthropic()

for row in client.beta.organization.analytics.cost.list(
    starting_at="2026-11-01T00:00:00Z",
    ending_at="2026-12-01T00:00:00Z",
    group_by=["claude_project_id", "tags.claude_project[cost_code]"],
    limit=1000,
):
    print(row.group.claude_project_id, row.cost.amount)
```

Swap `cost_code` for your organization's tag key, and do not rename `claude_project`.

**cURL.** Send the request and look at `has_more` in the response. While it isn't `false`, repeat the identical request with `page` set to the `next_page` value that the last response returned. A shell script that keeps only the first response misses every row on later pages.

**What stays the same.** All three clients need an Analytics API key that has the `read:analytics` scope; the Python code above picks it up from `ANTHROPIC_API_KEY`. The organization's primary owner enables the Analytics API and creates that key. If the only key on hand was issued to a parent organization, it can't be used to report by project tag.